**What blocks Claude Code from taking back a plugin marketplace**

Taking a plugin marketplace back from another source, when managed settings declare that marketplace, depends on two things in Claude Code: reaching the declared source and reading the list of installed plugins. Failure of either one stops it. When the list is the problem, Claude Code shows `The list of installed plugins (installed_plugins.json) could not be read, so marketplace "<name>", which managed settings declare, cannot be taken back from another source`. The file that holds that list is `installed_plugins.json`.